**Q: When a new AI model launches, I just look at its published scores. If they went up, it should be better for my research too, shouldn't it?**

A: Not necessarily. Claude Academy's AI Fluency for Scientists (beta) points out that new models come out often and that their public scores say little about your own work. It teaches you to build a personal benchmark instead: five tasks that give you a repeatable way to measure whether AI is getting better at what you care about. With it, you can tell in minutes whether a new model is better at your work. The same section of the course has you decide in advance what you will do when it is.